The regulatory lead at a small wearable-sensor company has a study that has been determined to be non-significant risk, and she is unsure where the protocol should explain why the lighter set of rules applies. The FDA Clinical Protocol Template, included with the clinical-trial-protocol skill in Anthropic's anthropics/healthcare repository, places that explanation in Section 6.1.1, Study Intervention Description. Its instruction covers a device study conducted under an Investigational Device Exemption (IDE) that "is determined to be non-significant risk, such that only abbreviated IDE requirements apply." When that holds, the justification is written in 6.1.1, next to the description of the device itself. She drafts her rationale there, in the same subsection that asks for the sensor's size, model and components.